**One server crashed instead of stopping nicely, and now my self-hosted Claude Managed Agents upgrade refuses to migrate. How can a dead server block anything?**

A server that didn't shut down cleanly still counts as running for 20 seconds. Starting the new release inside that window can produce the log message `servers of another release are still running`, and the migration is refused.

Your data wasn't touched, because a migration refused this way leaves the database unchanged. Go back to the "Stop running work" step of the upgrade and repeat the procedure from there. Make sure that every server stops, and if any of them went down uncleanly, wait the 20 seconds before you continue.